**Why the ID lists come up short**

*I add up the IDs on an `org_user_shares_retained` activity and get fewer than `resource_count`. I figured each list could hold 50 entries. What am I missing?*

The cap of 50 is shared. In the Claude Compliance API feed (`GET /v1/compliance/activities`), this activity records shares kept after a member left or was removed. It lists tagged IDs in four optional arrays: `claude_project_ids`, `claude_chat_ids`, `plugin_ids` and `skill_ids`. Together they hold at most the first 50 still-shared resources, so `resource_count` can be higher than the number of IDs you see.

Check `truncated`. It is true when the lists leave out some still-shared resources, or when the counts stopped at their limit.